**Message thread expiry while an async call is still working**

A message thread, in beta on the Claude Messages API under header `message-threads-2026-08-12`, keeps a conversation server-side only briefly: it expires 5 minutes after its last request, and each response the API stores restarts that period. An async tool call that takes minutes may therefore finish after the thread is gone. The request delivering that call's late result (its delayed outcome) then fails with a 404. Replaying the conversation from your own copy gets past the failure.